The `tool_result` block in a Compliance API remote session transcript (Claude Enterprise only) can end with extra `text` entries. They appear in some organizations, where Claude can pass connector text through a file and not write it in the conversation. In that case the entries normally hold the text, so a scan should cover tool inputs and tool results alike. Transcripts of local sessions, which run on users' machines, do not include these entries.